**Why a session may have no todo tools**

From Claude Code v2.1.268 onward (bundled in the TypeScript Agent SDK from v0.3.268), the model decides whether a session starts with tools for a written todo list. On Claude Haiku 4.5, Claude Sonnet 4.6, Claude Opus 4.7 and models earlier than those, they are available with no setup. On any other model they are missing until the session is opted in, and an unrecognized model ID is treated the same way. The tools governed by this rule are `TaskCreate`, `TaskGet`, `TaskUpdate`, `TaskList` and `TodoWrite`.